To see how people in a Claude Enterprise organization are using Claude, open claude.ai/analytics, the Analytics dashboard in claude.ai. Checking consumption and spending for a Claude Console organization, the kind for building with the Claude API, happens elsewhere: platform.claude.com/spending/api-usage is the Claude Console's Usage page, and platform.claude.com/spending/cost is its Cost page.